**Q: I've written plenty of notebooks, but never for Anthropic's cookbook repo. How does their audit want the body and the ending organized?**

For the body, the checklist in the cookbook-audit skill (anthropics/claude-cookbooks) wants sections that progress logically, are broken up with headers, and teach through demonstration. Code blocks get explanatory text before them and an account of what was learned after them.

The conclusion has four jobs on the checklist. It maps back to the learning objectives, summarizes what was accomplished, suggests ways to apply the lessons to the user's own context, and points to next steps or related resources. Section 4 of `style_guide.md` is the reference that the checklist gives for conclusions.